**Suggestions without edits**

Tunde is finishing a thesis simulation and wants a helper in Claude Code that critiques his code but leaves the files untouched. A read-only subagent, a specialized assistant with its own system prompt and tool list, does this. He saves the following as `~/.claude/agents/code-improver.md`:

```markdown
---
name: code-improver
description: Scans files and suggests improvements for readability, performance, and best practices. Use after writing or modifying code.
tools: Read, Grep, Glob
model: sonnet
---

You are a code improvement specialist. For each issue you find, explain
the problem, show the current code, and provide an improved version.
```

The block between the `---` lines is the YAML frontmatter: `name` identifies the subagent, `description` tells Claude when to delegate, `tools` lists only `Read`, `Grep` and `Glob`, and `model` selects Sonnet. The Markdown body underneath is the system prompt.